**Q: My understanding is that the meeting-prep skill in EULER for Partner Managers gives you a long report on the whole quarter. Correct?**

No, it is short, and its stats cover a 30-day window. The `partner-briefing` skill in the EULER for Partner Managers plugin generates a pre-meeting briefing about a specific partner, which the Claude marketplace listing describes as a "30-second read". It has three parts: what the partner will want to discuss, what you as the manager should bring up, and key stats from the last 30 days. For a quarterly document, the same plugin has a different skill, `generate-qbr`, which produces a Quarterly Business Review for a specific partner.